**Q: With no system prompt about it at all, how does Claude know when to ask the advisor model for help?**

The advisor tool (type `advisor_20260301`, beta) comes with its own built-in description. That text nudges the executor, meaning the faster model carrying out the task, to call the advisor at two moments: near the start of a complex task, and when it runs into difficulty.

Whether the built-in nudge is enough depends on the workload. Research tasks typically need no additional prompting. Coding is different: without system-prompt steering, the executor tends to under-call the advisor there, so Anthropic provides a suggested system prompt for coding tasks.